Anyone taking a retrieval system for Claude into production should consider a hosted vector database, according to the September 2024 Claude Cookbook guide to Contextual Retrieval. The guide's own Python example keeps embeddings in memory and serializes them with pickle, an approach picked for readability and for needing no external dependencies. Moving to a hosted service afterwards is meant to be straightforward, since the example class, `VectorDB`, mirrors the interface patterns used with production vector database solutions.